**Why MCP App views stop opening in the side panel partway through a conversation**

A user on the web or in Claude Desktop closes Claude's side panel while one of your connector's MCP App views is displayed there. Later views from that connector in the same conversation remain inline. Either of two user actions lifts this: clicking the expand button above one of the connector's inline views to open it, or reloading the page. The setting held back in the meantime is `preferredDisplayMode`, which a server sets to `fullscreen` in `_meta.ui` of a view's `ui://` resource to request the panel with no click.